The `bedrock-mantle` endpoint on Amazon Bedrock might not list Claude Opus 5.6 among its supported models, so look there first if an application calls it. When the model is missing, the application should call `bedrock-runtime` instead, which is the endpoint that the ID `global.anthropic.claude-opus-5-6` is meant for. That ID's `global` prefix lets AWS route requests worldwide. Ahead of any endpoint change, confirm support for the features the application depends on, token counting being one.